**Q: Our config still says `computer_20250124`. A colleague claims Claude Sonnet 5.5 takes it on Bedrock. True?**

No. Your colleague is probably thinking of a different version. For Claude Sonnet 5.5, no platform accepts `computer_20250124`, Amazon Bedrock included. The older computer use tool that Amazon Bedrock still accepts for this model is `computer_20251124`.

That exception is limited to Bedrock. On the Claude API and Google Cloud, `computer_20251124` returns a 400 with Claude Sonnet 5.5, and the only accepted form is the computer toolset, the current request shape for computer use:

```json
{"type": "computer_toolset_20260801"}
```

So your config has to change wherever you deploy. The toolset is generally available, needs no beta header, and takes neither a `name` nor display dimensions.